**Three situations, three clients: credential setup in the Anthropic Java SDK**

The same Java application can need a differently built Claude API client depending on where its credentials come from. All three variants below start from `AnthropicOkHttpClient` and produce an `AnthropicClient`.

**Situation one: Mara develops on her laptop.** She signed in earlier with `ant auth login`, which left her with a profile. The default setup can use that profile:

```java
AnthropicClient client = AnthropicOkHttpClient.fromEnv();
```

Her colleague never ran the command but has `ANTHROPIC_API_KEY` set, and the identical line serves him. It would also serve someone who has `ANTHROPIC_AUTH_TOKEN` set. This form is the preferred one for local development because no key gets hardcoded.

**Situation two: a component has to use one particular key.** Here the builder receives the key directly:

```java
AnthropicClient client = AnthropicOkHttpClient.builder()
    .apiKey("your-api-key")
    .build();
```

Reserve this form for cases where injecting a specific key is unavoidable. Otherwise stay with `fromEnv()`.

**Situation three: the key isn't scoped to one workspace.** The application then names the workspace itself. A workspace id has the form `wrkspc_...`, and it travels in the `anthropic-workspace-id` header:

```java
AnthropicClient client = AnthropicOkHttpClient.builder()
    .fromEnv()
    .putHeader("anthropic-workspace-id", "wrkspc_...")
    .build();
```

Note that `fromEnv()` shows up in two positions across these examples. In the first it is called on the class and returns a finished client. In the third it is one link in the builder chain, followed by `putHeader` and `build()`. The header is set on the client while it is being built, and `wrkspc_...` is the placeholder to swap for the real workspace id.